Unexpected latency from Claude Sonnet 4.6 can come from leaving its token-spending level unset, since the default is `high`. Most applications get the best mix of speed, cost and performance from `medium`, among them code generation, agentic coding and workflows heavy on tools. Quick chat, non-coding or high-volume traffic can drop to `low`. Keep `high` for complex reasoning where quality comes first, and `max` for peak capability regardless of tokens spent. The Messages API field to set is `output_config.effort`.